**Issue-tracker integration in Claude Code needs a one-time setup**

Issue-tracker integration lets Claude Code, Anthropic's coding agent, read a ticket, implement the fix and validate it in one conversation. Of the ten common developer use cases that the Claude Help Center describes for Claude Code, it is the only one that requires configuration. The requirement is an MCP connector that links the tracker to Claude Code through the open MCP standard. It is set up once, in `.mcp.json`, rather than for every ticket.